The memory lifecycle of a self-hosted Claude Managed Agents worker (beta) has four steps once it claims a work item whose session has memory stores:

1. It downloads every store to its `mount_path` under `/mnt/memory/`.
2. It opens those directories to the agent's usual file tools.
3. It syncs after tool calls, subject to the sync interval.
4. It runs a final sync, then removes the directories it created.

A store called "User Preferences" lands at `/mnt/memory/user-preferences/`, the same directory a cloud session uses, and the system prompt describes it to the agent.